**Feature clients in the Zoom Video SDK for Web**

Feature clients are the Level 2 objects that sit under the singleton `VideoClient` in the Zoom Video SDK for Web, alongside `Stream`, which handles media. The API reference in the video-sdk skill of the partner-built Zoom plugin (repository anthropics/knowledge-work-plugins) lists six of them: `ChatClient`, `CommandChannel`, `RecordingClient`, `LiveTranscriptionClient`, `LiveStreamClient` and `SubsessionClient`. Every method listed for these clients returns `ExecutedResult`, with one exception: `getSubsessionList()` on `SubsessionClient` returns `Subsession[]`.

```
ZoomVideo (module)
  └── VideoClient (singleton)
      ├── Stream (media operations)
      └── Feature Clients (chat, recording, etc.)
```